With five city agents built, a student developer cannot see how a retriever, which searches text, could ever find an agent. His stopgap is a dropdown menu where users pick the city.

The Claude Cookbook recipe "Multi-document agents" (published March 2, 2024; LlamaIndex, Python, Claude Opus 5.5) links each ReAct agent to an `IndexNode`, a top-level node that carries descriptive text and the agent itself. `agents` maps each title in `wiki_titles` to its agent:

```python
from llama_index.core.schema import IndexNode

objects = []
for wiki_title in wiki_titles:
    wiki_summary = (
        f"This content contains Wikipedia articles about {wiki_title}. Use"
        " this index if you need to lookup specific facts about"
        f" {wiki_title}.\nDo not use this index if you want to analyze"
        " multiple cities."
    )
    node = IndexNode(text=wiki_summary, index_id=wiki_title, obj=agents[wiki_title])
    objects.append(node)
```

The text directs single-city fact lookups to that node and warns against using it to analyze multiple cities.